**Inherited a code base: zero tests, zero docs. Useful to point Claude's text editor tool at it?**

Yes, both gaps match established uses of the tool. The first is documentation generation, where you ask Claude to add docstrings, comments or README files to the code base. The second is test creation, where Claude writes unit tests based on its analysis of the implementation.

A prompt such as "Add docstrings to the functions in `src/` and write unit tests for them" is the kind of request that can set this off. Include the tool, named `str_replace_based_edit_tool`, in the Messages API request. Since the text editor tool is client-side, your application performs the viewing, creating and editing that Claude asks for.